**Q: I can spot the refusals in my Claude batch results. What does the Python code for resending them to a different model in a new batch look like?**

Rebuild each refused request with its original `custom_id` and `params` that name the other model, here `claude-opus-4-8`. In this Python SDK code, `batch_id` is the ended batch and `prompts` maps each `custom_id` to its original prompt.

```python
retries: list[Request] = []
for entry in client.messages.batches.results(batch_id):
    result = entry.result
    if result.type == "succeeded" and result.message.stop_reason == "refusal":
        retries.append(
            {
                "custom_id": entry.custom_id,
                "params": {
                    "model": "claude-opus-4-8",
                    "max_tokens": 1024,
                    "messages": [
                        {"role": "user", "content": prompts[entry.custom_id]},
                    ],
                },
            }
        )

if retries:
    batch = client.messages.batches.create(requests=retries)
    print(batch.id)
```

The `if retries:` check creates the second batch only when the list has something in it, and `batch.id` holds the new batch's ID.